A bootcamp student, Kofi, has chatted with Claude in VS Code's panel all week. Today he opens a terminal, types `claude`, and the shell says it can't find the command. He assumes his installation is broken.

Nothing is broken. The Claude Code VS Code extension carries its own copy of Claude Code, and that copy is for the chat panel. It doesn't add the `claude` command to the terminal.

To run `claude` in any terminal, VS Code's integrated terminal included, Kofi installs the standalone Claude Code CLI (command-line interface) as a separate step. If his shell still can't find the command after that installation, he verifies his PATH, the list of folders the shell searches for commands.